Who needs to hear about it when European storage breaks? The status-page owner at an e-commerce product-description generator wants to know whether to warn one shop, some shops or all of them. The company serves Claude to its shops from one Google Cloud project and saved a bucket and key for both `us` and `eu`.

With Enterprise Frontier Safeguards (EFS; beta, called Preview by Google Cloud) on Claude Models on Google Cloud (Google managed), retained prompts and responses are stored in the platform's bucket. All end customers in the project share one bucket and key for each region. When a bucket or key becomes unavailable, every end customer who uses it is affected, and no one else is.

If the `eu` bucket fails, the notice goes to all shops that use that bucket. One key can serve several regions, so a key failure reaches everyone who uses that key.